Two account managers at an advertising agency disagree about which brief was uploaded to Claude and what Claude said about it. Tomasz, the agency's administrator, has a list of sign-in times, which settles nothing.

What he needs is the Compliance API, the content-carrying record for Claude. It carries three kinds of data: activity feed events, chat data, and file content. That lets it answer "what was said" and "what was shared," rather than only "who logged in when." The agency's Claude Enterprise Primary Owner enables it; for Claude chat it is generally available on Enterprise plans, excluding Public Sector organizations. The record helps Tomasz only if it was already on when the conversation took place. Whether the Compliance API meets a specific legal or regulatory requirement is a decision for an organization's legal and compliance owners, not for the administrator.